Getting cell type labels for a new spatial sample takes two more calls once the sample has been loaded into a trained resolVI spatial model from `scvi.external`. The scvi-tools skill of the Bio-Research plugin (anthropics/knowledge-work-plugins) first fine-tunes for at most 20 epochs, then predicts with `num_samples=3`, choosing `soft=False` so that labels come back in place of probabilities. Both steps run on the loaded query model, as `query_model.train` and `query_model.predict`, and they finish resolVI query mapping.

```python
query_model.train(max_epochs=20)
query_labels = query_model.predict(query_adata, num_samples=3, soft=False)
```